The revoked-CA case of a Claude Enterprise MCP tunnel check applies when your own certificate authority (CA) was revoked and no certificate or token on the tunnel is unknown. Calls fail until the CA is replaced. If a connect token leaked, the Owner first has new connect tokens deployed. After that, the Owner asks the engineer who runs the tunnel stack to follow **If the CA was revoked**.